**Knowing what to analyze in a practice case**

A spreadsheet full of case data still leaves open which analyses to run. In Claude Academy's example of case interview practice, Claude names four: break profitability down by product line, compare CAC (customer acquisition cost) with LTV (lifetime value) for each segment, assess competitive positioning with the extracted market data, and model growth scenarios by adjusting assumptions. Claude also poses questions to answer, such as which segment has the best growth opportunity and what lies behind the profitability problem. These questions and analyses make up the practice guide delivered with the model.